"We'll hook up our own key today and decide how long data is kept next sprint," says the lead developer of a museum audio-guide writer built on Claude Platform. Those steps are in the wrong order.

With customer-managed encryption keys (CMEK), attaching a key to a workspace on Claude Platform also locks that workspace's data retention setting, so the retention choice has to come first. Attaching can't be undone either: the key can't be removed from the workspace or replaced with another one.

The team should also know what the key covers. It protects data written after it takes effect. On Claude Enterprise the equivalent step is adding the key to the organization, which is just as permanent. For the audio-guide project, the sequence is to confirm the retention setting, confirm which key to use, and only then attach.